A Ruby or PHP web application that gives Claude tools doesn't need a separate Python service to get an automated agentic loop, and neither does a backend written in Go or Java. Anthropic's SDKs for those four languages carry the same beta feature found in the Python, TypeScript, and C# SDKs. It runs tools when Claude calls them, and it is called the tool runner.